`{"type": "adaptive"}` and `{"type": "enabled"}` are two settings for `thinking` in the Claude Messages API. Under the adaptive setting, Claude decides when and how much to think. The enabled setting is manual extended thinking, where the developer sets a `budget_tokens` of at least 1,024. Thinking tokens count toward the `max_tokens` limit, and which types are accepted depends on the model.

```json
{"type": "adaptive"}
```

```json
{"type": "enabled", "budget_tokens": 1024}
```